Before pointing a computer use agent at Claude Haiku 5.5, check whether its environment implements zoom. If the answer is yes, nothing about zoom has to be configured. If the answer is no, the feature must be disabled explicitly, because the `computer_toolset_20260801` toolset has it turned on by default. The addition that disables it uses the `configs` key:

```json
"configs": {"zoom": {"enabled": false}}
```